A platform engineer at a video streaming service wants an alert the moment Claude Code activity spikes. Her workaround polls the organization's usage report every thirty seconds and compares each response with the last, but the alerts arrive late.

Polling faster cannot fix this. The report comes from the Claude Code Analytics API, which returns daily aggregated metrics only and has no real-time mode. Each request covers the single day named in `starting_at`, and responses leave out anything newer than 1 hour.

The option to consider for live monitoring is Claude Code's OpenTelemetry integration, which is also the route for custom metrics and alerting. Its guide is at `https://code.claude.com/docs/en/monitoring-usage`. She can move the alert to OpenTelemetry export, which works on any plan, and keep the Claude Code Analytics API for day-by-day reports on sessions, commits and estimated cost.